A scheduled deployment in self-hosted Claude Managed Agents can stop starting sessions without any error showing in its runs. Two causes are worth checking. First, your servers may have been busy or down, which leads to runs that are late or skipped. Second, the server may be set up with your own authorization service, and a server configured that way doesn't run schedules.